**Q: How does the email-sequence skill say when each email goes out and who gets it?**

In the email-sequence skill of the Marketing plugin (Anthropic's knowledge-work-plugins repository), two per-email elements handle this.

Timing is given in days, counted either from the trigger event or from the previous email. It also notes whether the schedule should adjust based on engagement. The skill's example is "send sooner if they opened but did not click".

Segment/condition notes state who receives the email and who skips it. They include any behavioral or attribute-based conditions, as in the skill's example "only send to users who have not completed setup".